**A before-and-after view without computing a diff**

A restaurant menu manager lets Claude correct prices in a menu file. To show owners what changed, the developer saves a copy beforehand and compares the two versions himself.

For edits made through `text_editor_code_execution`, the file sub-tool of Claude's code execution tool, the result already contains the diff. A `str_replace` command returns this `content`:

```json
{
  "type": "text_editor_code_execution_str_replace_result",
  "old_start": 3,
  "old_lines": 1,
  "new_start": 3,
  "new_lines": 1,
  "lines": ["-  \"debug\": true", "+  \"debug\": false"]
}
```

Entries in `lines` start with `-` for removed text and `+` for added text. The other commands return different types:

- `view` returns `text_editor_code_execution_view_result` with `file_type`, `content`, `num_lines`, `start_line` and `total_lines`.
- `create` returns `text_editor_code_execution_create_result` with `is_file_update`, which tells whether the file already existed.

Since the fields differ, the app should branch on `type` before reading them.